**Q: Starting fresh with structured outputs on the Claude API. The sample I found sets `output_format` and sends `structured-outputs-2025-11-13`. Do I copy both?**

Copy neither. That sample follows the beta of structured outputs, the feature that guarantees schema conformance for Claude's responses. On January 29, 2026, it left beta on the Claude API for Claude Sonnet 4.5, Claude Opus 4.5, and Claude Haiku 4.5, and two things changed. The `output_format` parameter moved to `output_config.format`, and the beta header stopped being required. Existing beta users were allowed to keep sending the header during a transition period, which may be why samples like yours lingered. New code should put the format in `output_config.format` and skip the header. Structured outputs were still in beta on Amazon Bedrock and Microsoft Foundry on that date.